**Precedence rules for defaults in Anthropic Sandbox Runtime**

Anthropic Sandbox Runtime (srt) has several keys that govern anything its lists leave unnamed. These rules describe how they interact.

**Rule 1: the top-level `default`.** It takes `"deny"`, which is the default, or `"allow"`. Only macOS supports `"allow"`, and it must be paired with `network.default: "deny"`, the sole value of that key. The README cautions that `"allow"` blocks access to other hosts but leaves a command able to write a file that later runs outside the sandbox, a shell startup file for instance.

**Rule 2: what `"allow"` still restricts.** The network stays restricted, together with the ways of getting another program to use it: Apple Events, Launch Services, launchd jobs, Mach services, mounts, signals, raw packets, Unix sockets and typing into the terminal.

**Rule 3: exceptions to `"allow"`.** `filesystem.default: "deny"` keeps the full sandbox. A command wrapped with its own filesystem lists or credential env rules keeps the default profile.

**Rule 4: `filesystem.default`.** It settles whether an unlisted path is writable and inherits the top-level `default` when absent; reading is allowed either way. Under `"allow"` (macOS and Linux), `denyRead` and `denyWrite` apply but the mandatory deny paths do not, so anything that must stay unchanged needs listing, and on macOS a `denyWrite` path also holds through a linked folder.

**Rule 5: `filesystem.disabled`.** The value `true` ignores every list, and `disabled: false` wins over `"allow"`.

**Rule 6: an outer sandbox.** When srt runs inside any srt sandbox, meaning `SANDBOX_RUNTIME` is set and macOS refuses a second profile, the command runs under the outer one and only its rules apply.